Event planners at a catering company keep emailing the kitchen to ask which menus are available, although an internal tool server has the answer. Two people will fix this: the claude.ai Owner and an infrastructure developer. They need to agree who goes first.

With access already granted to their Enterprise organization, they use an MCP tunnel in Claude Enterprise, which adds a private Model Context Protocol (MCP) server to claude.ai as a custom connector. The work runs in this order:

1. The Owner (a member with the Owner or Primary Owner role) creates the tunnel and its tokens under **Organization settings > Tunnels**, at `https://claude.ai/admin-settings/tunnels`.
2. The infrastructure side takes those tokens and runs the tunnel stack, a few containers from Anthropic's published images, inside the company network.
3. The Owner returns and adds a connector under **Organization settings > Connectors**.

The developer starts second, since the stack needs the tokens.